**Separating retryable from non-retryable Claude API errors**

An application should treat a 429, a status of 500 or higher, or a network failure as retryable, and other 4xx responses as non-retryable. A handler with only one general clause loses that distinction, even though the Claude API SDKs define a distinct class per status for exactly this purpose. The remedy is a chain of clauses, with specific subclasses first and the base class last. Python, TypeScript, Ruby, Java, C# and PHP follow this pattern; the Go and Rust SDKs do not.